# Writing `callTool` and `approvedByUser` for Claude Managed Agents

Anthropic's reference custom tool loop for Managed Agents (beta, TypeScript) leaves two functions to the developer. `callTool` executes a custom tool, and `approvedByUser` asks a person whether a call may proceed. The loop suits clients that real users depend on, where a call can need approval or take over 325 seconds. It requires `@anthropic-ai/sdk` 1.19.0 or later, the first version with permission policies on custom tools.

```typescript
type ToolCall =
  | Anthropic.Beta.Sessions.BetaManagedAgentsAgentCustomToolUseEvent
  | Anthropic.Beta.Sessions.BetaManagedAgentsAgentToolUseEvent
  | Anthropic.Beta.Sessions.BetaManagedAgentsAgentMCPToolUseEvent;

const approved = await approvedByUser(call.name, call.input, signal);
text = await callTool(call.name, call.input, signal);
```

Outgoing events use `BetaManagedAgentsEventParams` and incoming ones use `BetaManagedAgentsStreamSessionEvents`, from the same namespace.

1. **Stop when the signal aborts.** The third argument is the task's `AbortSignal`. After each event the loop aborts any step that is no longer needed, and both functions should end at that point.
2. **Expect concurrent calls.** Steps start without being awaited, so several invocations can run together.
3. **Let `callTool` throw on failure.** The loop catches the exception and sends a `user.custom_tool_result` whose text is `Tool failed: ${error}`, with `is_error: true` and the call's ID in `custom_tool_use_id`. An empty return string becomes `"(no output)"` in the `content` array.
4. **Treat a throw from `approvedByUser` as fatal.** Nothing catches it inside the step. Unless the task was aborted, the error is logged and `process.exit(1)` follows.
5. **Make tools repeatable.** On every connection the loop clears `seen`, `calls` and `states` (its processed IDs, pending calls and call states) and replays the full event history. A tool that was running when the process died runs again. A tool that sets a stock count to 40 tolerates this, while one that adds 5 does not.